Marcus owns a bike repair shop. He has just read a business snapshot from Claude, found it useful, and would like one regularly. He also dislikes software that nags him with the same question.

The snapshot comes from business-pulse, a skill in Anthropic's small-business plugin, and its instructions address both points. On setup, the skill says that scheduling "is a property of this skill, not a reason for a separate command." The recurring schedule belongs to business-pulse itself, which has a Monday preset and a Friday preset.

On timing, the skill tells Claude to offer a cadence, meaning a recurring schedule, a single time. The offer comes after a pulse, the skill's name for the snapshot, that the owner found useful. Claude is told not to ask twice, so if Marcus declines, the offer isn't repeated.